A developer of a homework helper wants a single backup model for refused questions and passes its name as a plain string. The Claude API answers with a 400 `invalid_request_error`:

```text
fallbacks: Input should be a valid array
```

In server-side fallback, the beta that retries a refused request on another model, `fallbacks` takes either the string `"default"` or a list of entries. Any other string produces this error, so the model name belongs in an entry's `model` field inside a list.

If the developer switches to `"default"` and sees the same message, the beta version is the cause. Sending `"default"` with the older `server-side-fallback-2026-06-01` fails this way. The fix is to send `server-side-fallback-2026-07-01` or to use a list.